Agents built on Claude lose learned patterns between conversations unless those patterns are stored somewhere. To let Claude Sonnet 4.6 or another supported model keep notes and consult them later, the way a person uses a notebook, a developer gives it the memory tool. What Claude records in one conversation then remains available as reference material in future ones, so learning carries across conversations. The identifier for this tool's type is `memory_20250818`.